Network engineer Farid compares two runner machines hosting Claude Code sessions. The company gateway opens up one machine's traffic to Anthropic, while the other's passes through still encrypted.

Both are normal for the self-hosted Agent Proxy. For connections to the Anthropic API, the proxy decrypts the connection and can forward requests without a separate check, the request description it otherwise sends first. The decrypted traffic includes model calls, claude.ai connector calls, and the session's transcript. On some API routes, model calls included, the proxy redeems the token a runner or session sends for the Anthropic token, which the API accepts directly.

Farid's second runner registers directly, so its session's tokens also work without the proxy. For such a session, the proxy checks each API connection and can then pass that connection through without decrypting it.